Rashid administers Claude Enterprise for a retail chain. Several regional teams have had Claude capture their own versions of the company look, and he worries that someone could make an unapproved version the company standard or remove the official one.

Those saved looks are design systems: the colors, typography, components, and layout patterns that Claude applies to new designs and decks. They're managed in Settings > Design systems.

On Enterprise plans, admins can reserve three actions for specific users: publishing a design system, setting the organization default, and deleting design systems. Rashid can keep all three for the two people on his central brand team. The Artifacts admin guide for Team and Enterprise plans covers these controls in more detail.

Design systems are in beta, and on Enterprise they're off until an owner turns on Design systems in Organization settings > Artifacts.